`new_context` is an attribute in Claude Code's OpenTelemetry traces (beta) whose content depends on the span. On `claude_code.interaction` it is the user prompt. On `claude_code.llm_request` it is the new user messages and tool results sent with the request. Both need `OTEL_LOG_USER_PROMPTS`. On `claude_code.tool` it is the tool call's result, needs `OTEL_LOG_TOOL_CONTENT`, and is absent for `REPL` and `Poll`, the tools that run Code Mode code and return its output. It requires detailed beta tracing (`ENABLE_BETA_TRACING_DETAILED=1` plus `BETA_TRACING_ENDPOINT`, debugging only, allowlisted for interactive CLI sessions), sits outside the stable span schema, and is truncated at 60 KB by default.